A freelance developer named Tomás is building a dashboard that shows a client which Zoom meetings are live. He knows his always-open link to Zoom must signal regularly that it is still in use, and he wants to know how often and with what code.

The Zoom plugin for Claude answers this in its `setup-zoom-websockets` skill, which covers Zoom WebSockets, the persistent connections over which Zoom delivers events. The skill says Zoom closes idle connections, so its Node.js keep-alive pattern sends a ping every 30 seconds:

```javascript
// Send ping every 30 seconds
setInterval(() => {
  if (ws.readyState === WebSocket.OPEN) {
    ws.ping();
  }
}, 30000);
```

Here `ws` is the connection, and `WebSocket` comes from `require('ws')`. The interval of `30000` milliseconds equals 30 seconds. The `readyState` check means the ping goes out only while the socket is open; in any other state that round is skipped.